**Q: I figured Anthropic staff run the MCP Inspector V2 project. Who's actually in charge?**

The leads come from three other organizations. The Model Context Protocol (MCP) Inspector V2 Working Group has three WG Leads, each with an ongoing term and Maintainer-level membership: Cliff Hall of Futurescale (GitHub @cliffhall), Ola Hungerford of Nordstrom (@olaservo) and Bob Dickinson of TeamSpark.ai (@BobDickinson). Anthropic does appear on the membership list through Tobin South (@tobinsouth), who holds the Member level and is not one of the WG Leads. On Discord, the four are seaofarrows, olaservo, rddthree and tobinsouth respectively.